A security engineer at a shipping company wants employees to stop using Claude's web app now that they have moved from Claude Enterprise to Claude Desktop on 3P (Claude Desktop with inference on a third-party provider such as Amazon Bedrock). His draft firewall rule simply denies every Anthropic address he can find. The company delivers the app's settings through the Enterprise Admin Console.

For organizations that use the console, a blanket block is the wrong tool. They must not block claude.ai, api.anthropic.com, or the hcaptcha.com hosts while winding down Claude Enterprise. The fitting control is Tenant Restrictions: the engineer leaves those hosts reachable and limits claude.ai and api.anthropic.com to the company's own organizations. The allowed list has to include the ID of the new console organization.